**I connect Claude Desktop over SSH to a Mac mini. My project is in `~/Documents/site`, and I get `Couldn’t access this folder`. The folder is definitely there. What's going on?**

macOS can keep SSH logins out of folders under `~/Desktop`, `~/Documents`, and `~/Downloads`. On a macOS remote machine, that can produce `Couldn’t access this folder`, or `Couldn’t open this path` when you browse for a folder.

One fix is to move the project out of those three locations to another folder in your home directory. Alternatively, an administrator of that Mac can turn on **Allow full disk access for remote users** under **System Settings > General > Sharing > Remote Login**. That setting isn't limited to your account or project: it gives every remote user full access to the disk on that Mac.